A person who wants to reach their Claude account with existing Google credentials types their Google email address and Google password into a modal window and then clicks "Next," which authenticates them into Claude. That modal opens from the button labeled "Continue with Google," one of the two login choices shown by Claude on the web, on desktop and on mobile.